Suppose saved conversation history is replayed from a second account that has no link to the first. The request goes through, but the model never receives the reasoning stored in the earlier assistant turns. The cause is the account rule for Claude Fable 5.2 and Claude Mythos 5.2 thinking blocks: only the producing account or a linked account can use them, and the API drops a block that any other account sends instead of rejecting the call.